An IT coordinator at a design studio, Aiko, keeps an inventory of everything connected to Claude. For each add-on she records how many callable functions it brings and their exact names. The studio is adding web lookups served through its AWS account, and she needs the entry to be right.

The AWS Web Search plugin in the Claude marketplace lists a single tool:

```
amazon-web-search___WebSearch
```

The name has two parts, `amazon-web-search` and `WebSearch`, joined by three underscores, so Aiko copies it exactly as written. No other tool appears under Tools on the plugin's listing. Beside the name she notes what the plugin does: it gives Claude current information from the web with Web Search on Amazon Bedrock AgentCore, through an AgentCore Gateway in the studio's own AWS account.